Effort is a Claude API parameter with several levels, and choosing among them means trading cost against quality. The chosen level also interacts with thinking, so the two settings are best considered together. Effort isn't fixed for the life of a conversation: Claude Platform offers two ways to change it mid-conversation. The levels, their tradeoffs, the interaction with thinking and both ways of changing effort are explained at `https://platform.claude.com/docs/en/build-with-claude/effort.md`.